`ServerCapabilities` is the interface in the Model Context Protocol (MCP) 2026-07-28 schema, grouped under `server/discover`, that describes which capabilities a server may support. All seven of its fields are optional: `experimental`, `logging` (deprecated as of 2026-07-28), `completions`, `prompts`, `resources`, `tools` and `extensions`. The list covers the known capabilities only. It is not a closed set, so any MCP server can define additional capabilities of its own.

```ts
interface ServerCapabilities {
  experimental?: { [key: string]: JSONObject };
  logging?: JSONObject;
  completions?: JSONObject;
  prompts?: { listChanged?: boolean };
  resources?: { subscribe?: boolean; listChanged?: boolean };
  tools?: { listChanged?: boolean };
  extensions?: { [key: string]: JSONObject };
}
```